**What can outlast a Claude Managed Agents teardown on Kubernetes**

Storage and credentials can survive the teardown of Claude Managed Agents self-hosted sandboxes installed with the `cma-sandboxes` chart. A volume persists as long as the sandbox claim it belongs to still exists. The disk behind a volume persists when the storage class is a `Retain` one. For credentials, an environment that will not run anywhere else should have its environment key revoked as part of the removal.